**Can I mix and match geography settings across a Claude Managed Agents multiagent team? I was hoping for a `"global"` coordinator with a couple of `"us"` specialists.**

That mix isn't allowed. Multiagent rosters must be geo-uniform: the coordinator's `inference_geo` pin (the `model` field selecting which geography serves model requests) and the pin of every roster member must all hold the same value, or all be unset.

Since the field accepts `"us"` or `"global"`, you have three valid arrangements:

- Coordinator and all members pinned to `"us"`.
- Coordinator and all members pinned to `"global"`.
- No pin on the coordinator or on any member.

Pinning some agents while leaving others unset breaks the rule just as two different values do.